**Q: `settings_history_limit_exceeded` on Claude Code managed settings. How do I bring the count down?**

You can't lower it yourself. In the beta Claude Code Managed Settings API, this HTTP 400 error means the organization has reached its settings history limit, which is a cap on stored versions of its settings documents. Nothing in the API or in claude.ai lowers that count, so the organization needs to contact support.

It is a different limit from the one behind `settings_document_limit_exceeded`, which counts settings documents and can be eased by an owner removing unused documents in claude.ai, unless the history limit has also been reached. The history error's `details` object has the type `BetaSettingsHistoryLimitExceededErrorDetails`.